A Claude API response whose `type` reads `"service_account_workspace_member_deleted"` is the successful answer to a request to remove a service account from a workspace. Two more fields accompany it, `service_account_id` and `workspace_id`, and each echoes the ID that the request named. They describe what was asked for, so an already removed membership or a no-op on the implicit default-workspace membership also counts as success. The object comes from `DELETE /v1/organizations/workspaces/{workspace_id}/service_accounts/{service_account_id}`, the beta organization endpoint Delete Service Account Workspace Member.